**Q: Am I right that the same client ID and secret variable names apply to Zoom's REST API, Team Chat and WebSockets?**

You are. The environment variables hub in the Zoom plugin (a partner-built Claude plugin in the anthropics/knowledge-work-plugins repository) lists one pair of key names for all three:

```
ZOOM_CLIENT_ID=your_client_id
ZOOM_CLIENT_SECRET=your_client_secret
```

According to the hub, which maps common `.env` keys across Zoom products, `ZOOM_CLIENT_ID` and `ZOOM_CLIENT_SECRET` are typically used for OAuth, the REST API, Team Chat, WebSockets, RTMS and the Contact Center APIs. The RTMS entry carries a condition: it applies when RTMS is in OAuth mode. Both values are found in Zoom Marketplace under your app -> App Credentials.